# Comparison: `discovery` and `inline` Key Registration for SPIFFE Issuers on the Claude API

To accept a JWT-SVID, the signed JWT that a SPIFFE workload uses as its identity, Anthropic needs the trust domain's signing keys. Workload Identity Federation (WIF) for the Claude API offers two ways for a federation issuer to provide them.

| | `discovery` | `inline` |
|---|---|---|
| How keys reach Anthropic | Anthropic reads an OIDC discovery document | You register the JSON Web Key Set (JWKS) directly |
| What you prepare | A publicly reachable HTTPS endpoint | An exported JWKS |

The URL used in `discovery` mode is also subject to Anthropic's constraints on URL fields.

## Meeting the `discovery` requirement with SPIRE

SPIRE users supply the endpoint with the SPIRE OIDC Discovery Provider. This standalone helper serves `/.well-known/openid-configuration` together with a JWKS endpoint for the trust domain's JWT signing keys, and while it runs, a JWT-SVID validates the way any OIDC token does. Plan for it as its own deployment: a default SPIRE install leaves it out, and it is added as a separate service alongside SPIRE Server. Deploying it is half of the requirement, since `discovery` mode also depends on its being publicly reachable.

## Meeting it with another SPIFFE product

For an issuer other than SPIRE, that product's own documentation governs how to configure the OIDC discovery endpoint and how workloads retrieve JWT-SVIDs. After the product populates `iss` and `iat`, two claims that Anthropic requires, the Anthropic-side configuration, token use and rule scoping apply just as they do for SPIRE.